Single-workspace scope is one of two scopes available to a personal or service account key for the Claude API; the other is organization scope. A key scoped to one workspace works there and nowhere else. The scope adds two more ways for the key to stop working: its owner loses access to that workspace, or the workspace gets archived.